**Placing the Claude button's `<style>` block**

The `<style>` block that Anthropic supplies for Claude buttons holds the rules for `.claude-button` and related selectors, which style the sign-in and Linked billing buttons of Claude Platform OAuth (a beta that can change). It belongs in the page's `<head>`:

```html
<head>
  <style>
    .claude-button {
      --claude-button-fill: #FFFFFF;
      /* remaining button rules, shortened here */
    }
  </style>
</head>
```

One exception applies. Where the page's Content Security Policy doesn't allow inline styles, the rules inside the block move to the site's style sheet.